A webpage can contain hidden instructions that attempt to redirect an AI agent, a risk known as prompt injection. Any AI agent that acts in a browser faces it. Anthropic says the same risks apply to the browser built into Claude Cowork, which Claude uses in the Claude desktop app to navigate, read, click, and type on websites.